**Q: My chat UI streams Claude's replies. Once words start appearing, the request has cleared the safety checks, hasn't it?**

That assumption isn't safe. Safety classifiers run on responses as well as requests, and a refusal can end a Claude API response partway through. In a streaming app, this means a streaming refusal can come after the user already has text on screen.

Build the interface to handle that late outcome. A refusal is marked by `stop_reason` set to `refusal`. When you see it, discard the partial output, including what you've displayed, and show the `explanation` from `stop_details` or a message of your own. You can then retry on another model. Error handlers won't alert you, because the HTTP status is still 200.